**Two imports and one constructor call for a Go tool**

Building a tool for the beta tool runner in the Claude Go SDK, the helper that executes tools when Claude requests them, involves two packages. One supplies the client and the other supplies the tool constructor. Pass that constructor a name, a description and the handler function that does the work, then check the returned error on the next line. The constructor is `toolrunner.NewBetaToolFromJSONSchema`.

```go
import (
	"github.com/anthropics/anthropic-sdk-go/v2"
	"github.com/anthropics/anthropic-sdk-go/v2/toolrunner"
)

getWeather, err := toolrunner.NewBetaToolFromJSONSchema("get_weather", "Get the current weather in a given location.", handler)
if err != nil {
	log.Fatal(err)
}
```